**Worked example: mixing permission policies on one Claude Managed Agents agent**

An operations agent needs file tools, a shell and a GitHub MCP server. The team wants the server to judge most calls, wants a person to approve each shell command, and has no use for the web tools. It has also asked for fewer approvals on GitHub calls. This definition meets those needs:

```json
{
  "name": "Ops Agent",
  "model": "claude-opus-5-6",
  "mcp_servers": [{ "type": "url", "name": "github", "url": "https://mcp.example.com/github" }],
  "tools": [
    {
      "type": "agent_toolset_20260401",
      "default_config": { "permission_policy": { "type": "auto" } },
      "configs": [
        { "name": "bash", "permission_policy": { "type": "always_ask" } },
        { "name": "web_fetch", "enabled": false },
        { "name": "web_search", "enabled": false }
      ]
    },
    {
      "type": "mcp_toolset",
      "mcp_server_name": "github",
      "default_config": { "permission_policy": { "type": "auto" } }
    }
  ]
}
```

In the first entry, `default_config` makes `auto` (server evaluation of each call) the baseline for the built-in tools. The `configs` list then overrides it: `bash` waits for approval, while `web_fetch` and `web_search` are switched off.

The MCP part takes two pieces. The server is declared in `mcp_servers` under the name `github`, and the `mcp_toolset` entry refers to it through `mcp_server_name` and sets `auto`. MCP toolsets default to `always_ask`, and that default should stay unless the user wants fewer approvals.

This example puts `auto` in two `default_config` blocks, but an individual `configs` entry or a custom tool accepts it as well.

In Python, TypeScript and Ruby, pass this same shape as an untyped dict, object literal or hash. Python and TypeScript type-check `{"type": "auto"}` only from the release that adds it, although the wire API accepts it either way.